**GitHub issues and discussions for the Anthropic Terraform provider**

A GitHub issue is the way to report a problem with the Anthropic Terraform provider, whose repository is anthropics/terraform-provider-anthropic. When the issue is a bug, the report should include steps to reproduce, expected behavior, actual behavior, environment details, and relevant logs or error messages. Questions take a different route: the contributing guide asks people to open a discussion on GitHub.